**Q: I restart Claude Code a dozen times a day in the same terminal, and typing the screen reader flag each time is getting old. Is there an environment variable for this?**

There is. Set the environment variable `CLAUDE_AX_SCREEN_READER` to `1`:

```
CLAUDE_AX_SCREEN_READER=1
```

With that variable set, every Claude Code session in that terminal runs in screen reader mode, the plain, sequential text output with added labels and cues. You no longer need `claude --ax-screen-reader`, which applies to one session at a time. The mode requires Claude Code version 2.1.181 or later. Check the variable's name carefully, because the similar-looking `CLAUDE_CODE_ACCESSIBILITY=1` is an unrelated setting for screen magnifiers and does not enable screen reader mode.